Yesterday a product manager told Claude to load his connected services only when needed, during a lengthy spec review. Today he opened a fresh chat for a quick status check and was unsure whether yesterday's choice now governed everything.

It does not. Claude's **Tool access** mode, which controls how connectors (connected services) load, is set per conversation. The On demand selection he made belongs to the spec review alone. For the status check he can make a separate choice, such as Always available, without affecting the earlier chat.

Nor is a selection locked in, since it can be changed at any time. To set or switch it, he clicks "+" in the lower left corner of the chat or types "/", mouses over "Connectors," then "Tool access," and picks Auto, Always available, or On demand.